The placement of the model and the version reveals which Google Cloud offering a Claude request targets. A model in the URL with an `anthropic_version` body field (underscore) is the Agent Platform prediction format of Claude Models on Google Cloud (Google managed). A `model` body field with an `anthropic-version` header (hyphen), sent to a `/v1/{endpoint}` path, matches the Claude API format and belongs to Claude Models on Google Cloud (Anthropic managed).